**Writing a file-tool rule for the file that holds it**

How you allow file edits in Claude Code self-hosted sessions (public beta, Team and Enterprise) depends on where the rule is stored. The runner host's `settings.json` may contain a bare rule with no path. Settings committed to a repository may not, because a pathless rule would permit writes across the host, so they must limit the rule to the workspace. One slash at the start of the pattern refers to the project root, which gives the workspace-scoped form `"Edit(/**)"`.